The Anthropic-managed service account (ID `svac_...`) for Claude Managed Agents (beta) is created by Anthropic, one for each workspace where sessions run. Usage from sessions started with a workspace key or by a deployment is reported under it. The account is absent from the list of service accounts that you create yourself, and the service account endpoints of the Admin API don't return it.